The Scalable Capital plugin for Claude lets users prepare supported buy and sell orders. Preparation comes with a complete preview of the order and the required acknowledgements. According to the plugin's listing in the Claude marketplace, each order then needs two actions from the user: confirming it in chat and approving it in the Scalable App on their phone. The listing describes this for supported orders rather than for every possible order.